**Retrying a Zoom create-meeting call after `Too many requests`**

A 5-second pause followed by another attempt is how the Zoom plugin's meeting lifecycle example responds when a create-meeting call fails with `Too many requests`, the message it associates with Zoom's per-user limit. Three attempts are allowed by default through `maxRetries = 3`. Errors with a different message skip the wait and reach the caller at once, and the limit error also reaches the caller after the final attempt. The `catch` logic below comes from that example, in Anthropic's knowledge-work-plugins repository, inside a function named `createMeetingWithRetry`.

```javascript
if (error.message.includes('Too many requests')) {
  console.log(`Hit per-user limit. Attempt ${attempt}/${maxRetries}`);
  if (attempt < maxRetries) {
    await sleep(5000);
    continue;
  }
}
throw error;
```